**Q: My Claude Academy MCP chatbot started and printed something back when I typed. That means the setup is good, doesn't it?**

A reply merely appearing is not enough. To verify the baseline of the Model Context Protocol (MCP) chatbot starter project in "Building with the Claude API", type a question whose answer you can check on sight, such as "what's 1+1?". Then read the reply and confirm that the answer is actually 2. A correct reply proves three things at once: your API key works, the dependencies work, and the chat loop works. It tells you nothing about the document tools, since those have not been built at this stage.